**Q: Doesn't the quote-build skill in the Claude for Manufacturing plugin work out machine hours separately from labor hours? I figured there would be two estimates.**

A: No, there is one estimate. The machine and burden line in the skill's cost buildup is machine time × a rate covering the machine's cost of ownership. That time is the same setup and run hours the labor line used, "never a second estimate of them." Both halves of the line are cited. The rate cites its source, and the time cites its rung, meaning the level of the hours ladder in `hours-ladder.md` that supplied the hours, such as a current-revision routing or recorded closed-job actuals.